**Q: Is `permissions` in Claude Code's settings just allow, ask and deny?**

Those three rule arrays are only part of it. The `permissions` object takes keys such as:

- `allow`, `ask` and `deny`
- `additionalDirectories`
- `blockReadsOutsideWorkingDirectories`
- `blockWritesOutsideWorkingDirectories`
- `defaultMode`
- `denyInsteadOfPrompting`
- `disableBypassPermissionsMode`
- `disableAutoMode`

When you see a dotted name like `permissions.defaultMode`, it means the key sits inside the object:

```json
{
  "permissions": {
    "allow": ["Bash(npm run *)"],
    "defaultMode": "acceptEdits"
  }
}
```

Of these, `disableAutoMode` can also be written at the top level of the settings file, outside `permissions`.